The backend of a museum audio-guide product talks to outside services through one hand-written HTTP wrapper. Its author needs five small functions for the setups in which her script-writing agent runs: make one, see them all, inspect one, change one and remove one.

Those setups are environments in Claude Managed Agents (beta), and two paths cover all five functions. The collection path handles creating and listing. The path with an ID handles reading, updating and deleting.

```
POST   /v1/environments                    CreateEnvironment
GET    /v1/environments                    ListEnvironments
GET    /v1/environments/{environment_id}   GetEnvironment
POST   /v1/environments/{environment_id}   UpdateEnvironment
DELETE /v1/environments/{environment_id}   DeleteEnvironment
```

`POST` appears twice, and the path decides its meaning: without an ID it creates, with an ID it updates. GetEnvironment returns the environment's details. Her wrapper must send an API key, an `anthropic-version` header such as `2026-10-21`, and `anthropic-beta: managed-agents-2026-04-01`.